The `oci://` source is how Argo CD 3.1 or later references the Claude Enterprise MCP tunnel chart that you verified. It has three fields:

```yaml
source:
  repoURL: oci://us-docker.pkg.dev/anthropic-public-registry/charts/tunnel
  path: .
  targetRevision: <chart-digest>
```

The last field must hold the chart digest. Replace it with a chart version and the pin is lost, because Argo CD then deploys whichever chart the registry serves.